Aikido Security, the security scanning plugin for Claude Code, attaches four pieces of information to every finding that it reports. These are the finding's title, its severity, its location and the line numbers involved, so each reported issue can be traced to a specific place in the code.